Where do file-related types come from when a C# program uses the Files API of the Claude API? They are not among the message types in `Anthropic.Models.Messages`. Anthropic's official C# SDK exposes the operations through `client.Files`, as in `client.Files.Download(fileId)`, and keeps the matching types in a namespace of their own, `Anthropic.Models.Files`.

```csharp
using Anthropic;
using Anthropic.Models.Files;
```